A technical writer's agent says it saved a design to `/mnt/session/outputs/design.md`, but the chat shows only a summary. She wants the full document in her Python script.

In Claude Managed Agents (beta header `managed-agents-2026-04-01`), a file the agent produced with the `write` tool can be recovered from the session's event log. Each write is an `agent.tool_use` event whose input holds the `file_path` and the `content`. She lists the events with the Python SDK, matches the tool name and path, and keeps the last match in case the agent revised the file:

```python
BETAS = ["managed-agents-2026-04-01"]
design = ""
for ev in client.beta.sessions.events.list(session.id, limit=1000, betas=BETAS):
    if (
        ev.type == "agent.tool_use"
        and ev.name == "write"
        and ev.input.get("file_path", "").endswith("design.md")
    ):
        design = ev.input["content"]
```

Because the loop overwrites `design` on each match, it ends holding the final write.